**Background sessions in Claude Code**

A background session is any session listed in agent view, the research-preview screen opened with `claude agents`. Claude Code counts it as a background session whether or not you are currently attached to it. A session launched by running `claude` directly works differently: it is tied to the terminal where it started and ends when that terminal closes. The exception is a directly launched session that you send to the background.